**Three files for a tool-call counter in Claude Code**

Counting Claude's tool calls, showing the number next to the spinner while Claude works and printing it with `/tally` takes three hand-written files. A manifest goes in `.claude-plugin/plugin.json`. A pointer to your code goes in `hooks/hooks.json`. The JavaScript itself, known as the hooks module, goes in `hooks/register.js`. Together they form a mod, a Claude Code plugin that handles events, and this tutorial example is named `first-mod`. Build it with Claude Code v2.1.287 or later.